**The vidIQ connector for Claude**

vidIQ is listed in the Claude marketplace under the tagline "Research and create for YouTube, Instagram & TikTok." Its listing says that vidIQ gives Claude access to creator intelligence and content workflows across those three platforms. The tagline names two activities, research and creation, and the description adds a third, which is analyzing connected channels and managing lists of competitors.

The research side is described in most detail for YouTube. According to the listing, Claude can use vidIQ to research keywords, trends, outlier videos, channels, competitors, transcripts, comments and performance data on that platform. These subjects run from single search terms to whole channels, and they include text attached to videos in the form of transcripts and comments.

Analysis applies to connected channels, which Claude can examine with YouTube Analytics. The connector also lets Claude manage competitor watchlists, so competitors appear twice in the description: once as a research subject and once as a list to be maintained.

Creation covers both writing and media. The listing says that Claude can generate titles, scripts, clips and comment-reply drafts. It can also find stock B-roll, meaning supplementary footage cut in alongside the main shots of a video. Composing and editing media and rendering motion graphics complete the set of creation workflows that the listing names.